**How is the Zoom Video SDK for Flutter organized, and when should I hook up my listeners?**

According to the `zoom-video-sdk-flutter` skill in the partner-built Zoom plugin for Claude (repository anthropics/knowledge-work-plugins), the SDK has a helper-based API surface and an event model. On timing, the skill advises binding listeners early: "Integration is strongly event-driven; bind listener flows early." Two linked documents go further. SDK Architecture Pattern, at `concepts/sdk-architecture-pattern.md`, covers the helper-based API surface and event model, while Event Handling Pattern, at `examples/event-handling-pattern.md`, deals with listener mapping and action routing.